Holding overall alpha at 0.05 across repeated looks at efficacy data is the job of O'Brien-Fleming or Lan-DeMets alpha spending within a group sequential design. Stopping for futility is decided differently, by whether conditional power falls under a chosen threshold such as 20%. Safety has no formal boundary and rests on review of unblinded data by the data and safety monitoring board (DSMB). Multiple looks also lead to adjusted p-values and confidence intervals, and, where applicable, estimates corrected for early stopping bias. These are the methods for planned interim analyses in the clinical-trial-protocol skill of Anthropic's life-sciences repository.